A user who deletes files in Claude Desktop's workspace virtual machine may find that the device gains no free space. On a Windows device with less than 20 GB free, a few restarts of Claude can recover it. Once free space falls below 5 GB, the app may remove old temporary files and idle tasks' caches. An administrator of a third-party (3P) deployment should therefore budget device storage and backup storage for the whole disk size configured in the key `workspaceVmDiskSizeGB`.